**Q: Linear side of the Claude Managed Agents bridge quickstart: where do I create the app, and which URLs go in it?**

In Linear, go to **Administration → API → OAuth Applications → Create new**. For the Linear × Claude Managed Agents bridge in anthropics/claude-quickstarts, fill it in as follows, where `<url>` is the bridge's public URL (the value of `BASE_URL` in `.env`):

- **Developer URL:** any real `https://` URL. It is cosmetic.
- **Callback:** `<url>/oauth/callback`
- **Webhook:** `<url>/linear-webhook`, with events set to Agent session events.

Once the app exists, copy three values into `.env`: the client ID, the client secret and the webhook secret. The `/linear-webhook` endpoint is the one Linear calls when someone @mentions the agent in an issue or assigns the issue to it.